**Q: The same supplier's name is printed three different ways across my invoices. How does the ap-processor skill deal with that?**

The ap-processor skill in Anthropic's Small Business plugin matches the printed vendor name to the ledger record before it codes a bill, and it tells Claude to handle the common noise in names. Its example is this trio, which it says is usually one vendor:

- `ACME SUPPLY CO`
- `Acme Supply`
- `ACME SUPPLY #4412`

Differences in capitalization, a suffix like "CO" or an appended number therefore usually still point to a single vendor. The skill keeps both pieces of information for each bill: the vendor name as printed and the matched vendor record in the ledger.